# Side by side: the inputs review page and the results page

Eval work with the `claude-api` skill can involve two kinds of custom HTML page. An inputs review page lets the user inspect the inputs an eval will use. A results page presents hillclimb outcomes in a form that the builder's `report.html` does not offer.

| | Inputs review page | Results page |
|---|---|---|
| Prerequisite | The flow directory, created if the review comes first | The report builder has already run |
| Content | Every input, in full, with id and tags | Numbers computed from run files |
| Directory that data-supplied paths must resolve inside | The one the inputs came from | The flow directory |

**What only the review does.** It prints the question the user is being asked and how to respond, which is in chat, by case id. No input is omitted or cut short. Its path boundary differs from that of other pages, but the conditions do not loosen: a path taken from the data must be a regular file, with no symlink, no `..`, no absolute path and no URL.

**What only the results page does.** It derives each figure from `results.jsonl`, `errors.jsonl`, `vN/change.*` and `_state.json`, the last of which supplies the split and the best variant. Typing a number in by hand is ruled out. These duties come on top of the general rules for custom pages and replace none of them.

**What they share.** Each is a single self-contained `.html` file stored in the flow directory, the folder that holds a run's files. Each has its own name, which is never `report.html`, and the script that builds it sits next to it.